The `cold-start-interview` skill of the litigation-legal plugin, in Anthropic's GitHub repository anthropics/claude-for-legal, ends by having Claude write a practice profile, the file that records the interview answers. The skill instructs Claude to use this template as the scaffold of sections:

```
${CLAUDE_PLUGIN_ROOT}/CLAUDE.md
```

Claude fills in every part it captured, leaves `[PLACEHOLDER]` wherever the user skipped one, and dates the footer. The finished profile goes to the plugin config at `~/.claude/plugins/config/claude-for-legal/litigation-legal/CLAUDE.md`.